The `beta()` method on an Anthropic Java SDK client opens access to most beta features of the Claude API, which are capabilities offered before general release. A message request made through it takes the form below. Calling `beta()` is only half of the setup: each particular feature is enabled by adding its beta header with `.addBeta()` while the message parameters are being built.

```java
BetaMessage message = client.beta().messages().create(
    MessageCreateParams.builder()
        .model(Model.CLAUDE_OPUS_5_6)
        .maxTokens(1024L)
        .addBeta(AnthropicBeta.CONTEXT_MANAGEMENT_2025_06_27)
        .addUserMessage("Hello, Claude")
        .build());
```

Here the header enables context editing, and `MessageCreateParams` comes from `com.anthropic.models.beta.messages`.